The `material-contract-schedule` skill in the corporate-legal plugin (anthropics/claude-for-legal) states three things that it does not do. It does not decide the materiality definition, which is in the purchase agreement. It does not obtain consents and only tracks which ones are needed. It does not draft the rep, meaning the representation in the purchase agreement that the schedule lists all Material Contracts. Its job there is to populate the schedule that the rep references.